Example text, shown in [regular font], is included in the clinical trial protocol template of the clinical-trial-protocol skill in Anthropic's anthropics/healthcare repository as an aid to protocol writing. A writer can incorporate it as written or modify it to suit the study intervention (the drug, biologic or device), the design and the conduct of the planned clinical trial. If it is not appropriate to the protocol, it should be deleted.